**`BetaDream` object**

`BetaDream` is what the Claude API's Get a Dream endpoint (`GET /v1/dreams/{dream_id}`) returns. It describes a dream, an asynchronous job that reorganizes a memory store. Its example 200 response contains `id`, `type` (`"dream"`), `status` (shown as `"pending"`), `created_at`, `ended_at`, `archived_at`, `error` (with `message` and `type`), `inputs`, `outputs`, `instructions`, `model` (with `id` and `speed`), `output_behavior`, `session_id` and `usage`. The Dreams API is in research preview, so this shape may change without a deprecation period.